**Our `source` values are a jumble**

*Some of our Claude API search results use full links, others use short paths, and a few point at a "latest" page that moves every release. Citations still come back. Does it matter?*

It matters because each citation carries the `source` you provided on the `search_result` block. The field is required and holds a URL or identifier, and best practice has two parts.

First, use clear, permanent URLs, so replace links that move with addresses that keep pointing at the same content. Second, pick one source format and apply it across the whole application instead of alternating between full links and fragments.

```json
"source": "https://docs.company.com/api-guide"
```

Normalizing the value in the one place where your code builds `search_result` blocks keeps every citation in the same form.